**Same label in WorkOS and the Claude Console: are they linked?**

*I picked RS256 under "ID token signing algorithm" in WorkOS and expected Anthropic to follow along. Sign in with Claude still sends ES256.*

The two controls share a name, but they do different jobs. The WorkOS one decides only which ID tokens WorkOS accepts. Algorithm settings in `openid-client`, NextAuth.js and Spring Security work the same way. Anthropic changes how it signs your tokens only when the app's own **ID token signing algorithm** is switched in the Claude Console. For this beta feature, the first fix that fits is to set WorkOS to ES256. The Console switch to RS256 is meant for a library or service that can't verify ES256.